**A research tool whose agent tries to start other agents**

For a market research product, a developer has the main agent run a script that launches more agents and messages them through the Claude API. The script runs in a `limited` cloud sandbox.

Claude Managed Agents (beta, header `managed-agents-2026-04-01`) rejects this pattern with any key. From a `limited` cloud sandbox, these calls fail:

- Creating or updating agents, sessions, environments or deployments
- Sending session events
- Running or unpausing a deployment

A key from the session's organization gets 400. A key from another organization gets either 400 or 403, so swapping keys does not help.

These errors reach sandboxes in stages from December 14, 2026. The developer moves the launching and messaging code out of the sandbox now, even where it still succeeds.